**Full file paths in a credential helper**

A credential helper, the executable that prints the inference token for Claude Desktop on 3P, should refer to every file it reads or writes by its full path. Relative paths are resolved against the helper's working directory, and that directory can be a system folder where users have no write access: `/` on macOS and Linux, or `System32` on Windows, for example.